**Our agent initiates bank transfers through a custom tool that our backend executes. Anything special about permissions for that?**

Yes. In Claude Managed Agents (beta), any tool that can move money, such as one for payments, withdrawals, transfers or payouts, should have a person approve each call. Set its `permission_policy` to `always_ask`, which holds every call for approval. Don't use `always_allow`, which is the default for custom tools and passes every call through unchecked. Don't use `auto` either, since the server can allow a call with no person involved. Because yours is a custom tool, your application does the execution, so it must not run a transfer until a person has approved that call. Approving calls in code without showing them to someone doesn't meet this bar.